**Q: How fast does Genspark ship, and with how big a team?**

At the time of Anthropic's Genspark customer story, the company had been shipping major versions of its AI Workspace product on a roughly two-month cadence, with a team of roughly 50 engineers. Version 3.0 was the most recent release, and 4.0 was already in planning. AI Workspace is the product in which one prompt produces slides, spreadsheets, documents, design posters or websites. The same story reports that those engineers produce all of the company's code through AI tools, and that CTO Kay Zhu regards execution speed as the moat.